`entity.type_id`, `entity.type`, `entity.uid` and `entity.data.review_date` describe the attestation on an Open Cybersecurity Schema Framework (OCSF) 1.6.0 event mapped from the Anthropic Compliance API activity `org_security_control_attestation_updated`. The first two are constants: `99` (Other) and `Security control attestation`. `entity.uid` is a copy of `control`. `entity.data.review_date` is a copy of `review_date`, the attestation's end date, and is omitted when that field is absent or `null`.

```json
{
  "entity": {
    "type_id": 99,
    "type": "Security control attestation",
    "uid": "mdm_chat_required_organization"
  }
}
```